**Q: I always thought you had to click "Cowork" in the message box before giving Claude a multi-step job. The option isn't there for me. Did I lose the feature?**

Not necessarily. Selecting **Cowork** first is how you start a session on accounts with the legacy setup, where the message box shows **Chat** and **Cowork** as separate options. If Chat and Cowork are combined for your Claude account, those two options are hidden and there is nothing to select. Open any new conversation and describe the task you want done. A combined account is only one possible reason for missing options: incognito, an organization that turned off Cowork, or **Cowork in the cloud** being off can also hide them.